**Why "Premium" may be missing when upgrading a Claude Team member**

If an attempt to move a Claude Team plan member from Standard to Premium stalls because no "Premium" choice is listed, the cause can be that the plan has no Premium seats at all. Buying one or more, which an Owner or Primary Owner does in Organization settings > Organization and access, makes the option appear. Seat types that the plan does not own are left out of the Tier dropdown in Organization settings > Members.